# Charter Review: A Hypothetical MCP Interest Group Draft

This review checks an imagined Model Context Protocol (MCP) Interest Group (IG) charter against SEP-2149 (created 2025-01-15, Final, a historical record of the accepted design). That proposal has two parts. Group Governance sets rules for all Working Groups (WGs) and IGs, lighter for IGs where appropriate. The Charter Template is what each group fills in to describe its particular mission, scope, leadership and operations.

**Draft clause:** "Where this charter conflicts with general MCP group rules, the charter prevails."

*Comment:* Remove this. The governance rules bind every WG and IG, and no individual charter can override them. Differences between WGs and IGs exist only where the rules note them explicitly.

**Draft clause:** "Because this is a discussion group, our Facilitator needs no standing on the Contributor Ladder."

*Comment:* This conflicts with the leadership rules. A Facilitator, which is the IG name for a Lead, must hold at least Member status on the MCP Contributor Ladder, exactly as a WG Lead must. The same person also has to show sustained engagement with the group's scope area, be capable of facilitating across organizational boundaries and commit to running the group's operations.

**Draft clause:** "Sponsor: one Core Maintainer."

*Comment:* Sponsorship is insufficient. The group and its leadership need two or more Core Maintainers as sponsors, or alternatively one Lead Maintainer.

**Draft clause:** a description of the group's mission and scope.

*Comment:* This belongs in the charter, since documenting the group's own mission and scope is what the template is for.